**I left comments on the diff. Why hasn't Claude reacted?**

*In a Claude Code cloud session I commented on a few lines and figured Claude would pick each one up as soon as I hit Enter. Nothing happened.*

Pressing Enter in the comment box isn't what delivers the feedback. Inline comments reach Claude when you send your next message in the chat, so write one and send it.

The full flow in the diff view is: hover over a line, click the **+** that shows up next to its line number to open a comment box, type your feedback, and press Enter. Repeat for other lines, then send a message. Claude sees every comment together with its location, so you don't need to restate which line you meant.